Two weeks are budgeted at a car-wash chain to rewrite forty places where its booking chatbot asks Claude for a reply. One day is budgeted for the shell scripts that staff use to try out prompts.

The estimate overstates the first job. In a migration from Claude Models on Google Cloud (Google managed) to Claude Models on Google Cloud (Anthropic managed), which is the Claude API run by Anthropic through a Google Cloud project, SDK code gets a new import and client. Its Messages API calls stay as they are, with two exceptions: model IDs and features. The team reviews the IDs and checks every feature the chatbot uses against the feature support of the Anthropic managed offering.

The shell scripts send cURL requests, with no client to swap. Each one needs three edits: the URL, the headers, and the body.